A fitness studio's booking app needs an agent to analyze a year of class attendance. The developer has already uploaded the spreadsheet through the Claude Files API, yet she is now pasting thousands of rows into the first message because she doesn't know how to hand the agent the file itself.

Claude Managed Agents (beta) can mount an uploaded file into a session. In the Anthropic C# SDK, she adds a `Resources` list to the session create call, with a `BetaManagedAgentsFileResourceParams` that carries the file's ID. Below, `meta` is the object returned by her upload:

```csharp
using Anthropic.Models.Beta.Sessions;

var session = await client.Beta.Sessions.Create(new()
{
    Agent = agent.ID,
    EnvironmentID = environment.ID,
    Resources = [new BetaManagedAgentsFileResourceParams { FileID = meta.ID }],
});
```

With the spreadsheet mounted, her message only has to describe the attendance analysis she wants.